**I have a beta header string. Where does it go?**

*A teammate sent me the header name for a Claude API feature that's still in beta and said "just enable it." I'm fairly new to the Anthropic Python SDK and don't see where.*

Two pieces work together. First, make the call through the client's `beta` property, which exposes most beta API features. Second, put the header string, the identifier that enables that particular feature, in the `betas` list when you create the message. Here the header is the one for context editing:

```python
from anthropic import Anthropic

client = Anthropic()
response = client.beta.messages.create(
    model="claude-opus-5-6",
    max_tokens=1024,
    messages=[{"role": "user", "content": "Summarize our plan."}],
    betas=["context-management-2025-06-27"],
)
```

Substitute your teammate's header. Beta features are there so developers can try new functionality and send early feedback.